**Q: Searched all my settings files and `permissions.blockWritesOutsideWorkingDirectories` isn't in any of them. Claude Code still says writes outside the working directories are blocked. Where is this coming from?**

Your own settings files aren't the only origin. The setting can be supplied through `--settings`, or by a host application. There is also a case in which the block applies for a different reason: Claude Code refuses writes outside the session's working directories while it can't read `permissions` in your managed settings.

In any of these situations, the person to ask is whoever launches or manages your Claude Code session. Changing the permission mode won't help when the setting is on, because the refusal applies in every mode.